Lars maintains an open-source build tool and committed a project setting that moved temporary files to a directory of his choosing. A contributor reports that it has no effect anymore.

Since Claude Code 2.1.251, the `env` block of a project-level `.claude/settings.json` no longer sets these variables:

- `CLAUDE_CONFIG_DIR`
- `CLAUDE_CODE_TMPDIR`
- `TMPDIR`, `TMP`, and `TEMP`

Lars had put `CLAUDE_CODE_TMPDIR` in the repository's `.claude/settings.json`, so versions from 2.1.251 on do not take it from there.

Three places remain for setting these variables: the shell, user settings, and managed settings. Lars can remove the entry from the project file and ask contributors who want the custom directory to set the variable in their own shell or user settings. An organization can set it in managed settings.